A platform engineer has been asked to estimate how many weeks her team would lose to plumbing if it added a new AI toolkit to an existing product. She looks for an account from a company that has done it.

Anthropic's case study on Zencoder, a provider of AI agents for software engineering, describes its integration of the Claude Code SDK as natural and straightforward. It credits the SDK's industry-standard patterns, particularly its support for MCP (Model Context Protocol), which Zencoder had already adopted. That prior adoption is part of why the fit was easy. The case study also says the SDK's "clean, well-documented APIs" let Zencoder's team skip integration challenges and go straight to building features for its agent platform.